**Practicing MCP on a document management system**

Someone who wants practical experience with the Model Context Protocol (MCP) can get it by building a document management system whose tools read and edit documents. The same learner may also want to study how autocomplete and context injection for AI conversations serve as integration patterns. Both the project and those patterns are covered in "Introduction to Model Context Protocol", a course on Claude Academy.